**Q: After I delete a workspace from a telemetry destination's list, is the response empty, or is there something I can check?**

There's a body to check. The Claude API's beta endpoint `DELETE /v1/organizations/telemetry_destinations/{destination_id}/workspaces/{workspace_id}` returns a `BetaDeletedTelemetryDestinationWorkspace` object, which confirms that the workspace came off the destination's list. A 200 response looks like this:

```json
{
  "telemetry_destination_id": "telemetry_destination_id",
  "type": "telemetry_destination_workspace_deleted",
  "workspace_id": "workspace_id"
}
```

`telemetry_destination_id` identifies the destination, `workspace_id` identifies the workspace, and `type` is `"telemetry_destination_workspace_deleted"`. That confirms the removal from the list. The effect on spans depends on the list type: they stop under `include` and start under `exclude`.